**Glossary of message thread terms (Claude Messages API, beta)**

**Message thread.** A conversation that the API keeps on the server for a short time, so that requests after the first don't have to carry the history. It isn't a separate endpoint. You take an ordinary Messages API request and add two things: a `thread` parameter and the beta header `message-threads-2026-08-12`. Before the API calls the model, it reassembles the conversation from what it stored, and it answers with the usual message.

**Create request.** A request with `"thread": {"type": "create"}`. It contains the full conversation together with `system` and `tools`.

**Continue request.** A request with `"thread": {"type": "continue", "previous_message_id": "<previous id>"}`. Its messages are only those added since the previous response.

**`thread_not_found`.** The code on the 404 error that a continue request receives when the API can no longer continue the thread.

**Replay.** The recovery from `thread_not_found`. You send a new create request with the whole conversation, including the new messages that the failed request carried, plus `system` and `tools`. Later turns continue from the `id` of that new response.

**Thread helper.** An SDK object that builds each create and continue request for you. It also performs the replay without any code from you.

**Session thread.** A concept in Claude Managed Agents. The name is similar, but it is a different thing from a message thread, which belongs to the Messages API.

**Supported platforms.** Message threads are in beta on the Claude API, Claude Platform on AWS, Claude Models on Google Cloud (Anthropic managed) and Microsoft Foundry.